Hoping to point a deployment at a test workspace, a developer on a parcel-locker support bot edits the workspace ID in the Terraform configuration and keeps the same credential. The run stops instead of switching.

In the Anthropic Terraform provider (`anthropics/anthropic`, in beta) on the Claude API, `workspace_id` is optional and doesn't select the workspace. The credential determines it, and the provider stops if `workspace_id` differs from the credential's workspace. Reaching the test workspace therefore takes a credential for that workspace.

One exception exists from provider version 0.2.0. An API key that isn't scoped to a workspace acts in whichever workspace `workspace_id` names. An Admin API key doesn't qualify for this exception.